A machine learning engineer's company reaches Claude through Google Cloud. His home-made script fetches a Google token, pastes it into each request, and breaks whenever the token goes stale.

The `ant` CLI, the official Claude Platform command-line tool, supports Claude Models on Google Cloud (Anthropic managed) and removes that chore. He signs in with Google, then names his project and his workspace, whose ID begins with `wrkspc_`:

```sh
gcloud auth application-default login

export ANTHROPIC_GOOGLE_CLOUD_PROJECT=my-project
export ANTHROPIC_GOOGLE_CLOUD_WORKSPACE_ID=wrkspc_...
ant models list
```

From then on `ant` routes requests through the Google Cloud gateway and keeps the Google access token fresh itself. An API key, an auth token or a profile named with `--profile` would take precedence over these settings, so he runs `ant auth status` to confirm that Google Cloud is in use.